**Code Review: Merging Results in a Hybrid RAG Retriever (Python)**

**Change under review.** The author wraps a vector index and a BM25 keyword index in the `Retriever` pattern from the Claude Academy course on Claude with Google Cloud's Vertex AI, for a retrieval-augmented generation (RAG) pipeline. The merge step is still unwritten, and the author proposes adding together each chunk's scores from the two indexes.

```python
class Retriever:
    def __init__(self, *indexes):
        self._indexes = list(indexes)
    
    def add_document(self, document):
        for index in self._indexes:
            index.add_document(document)
    
    def search(self, query_text, k=1, k_rrf=60):
        # Get results from all indexes
        all_results = [index.search(query_text, k) for index in self._indexes]
        
        # Apply reciprocal rank fusion
        # ... merge logic here ...
```

**Approved: the structure.** The constructor turns `*indexes` into the list `self._indexes`. `add_document` hands each document to every index, and `search` gathers one result set per index into `all_results`. The defaults `k=1` and `k_rrf=60` match the pattern.

**Change requested: do not sum raw scores.** Vector search returns cosine similarity scores and BM25 returns relevance scores. They come from different scoring systems, so they cannot be combined directly.

**Use instead: Reciprocal Rank Fusion (RRF).** RRF merges results by where each chunk placed in each list and disregards the raw numbers. A chunk ranked first by BM25 contributes the same amount as one ranked first by vector search. The `k_rrf` parameter supplies the constant in the RRF formula.

**Keep the merge general.** RRF works regardless of how many indexes are combined, so the merge logic should go through all of `all_results` and avoid assuming there are exactly two result sets.